**Q: I'm new to Claude Managed Agents and using Java. After I update my agent, I want to log which version it's now on. Do I have to make a second request to look that up?**

No second request is needed. In the Java SDK, the beta call `client.beta().agents().update(...)` returns the updated agent, and `.version()` on that return value gives the new version.

```java
import com.anthropic.models.beta.agents.AgentUpdateParams;

var updatedAgent = client.beta().agents().update(agent.id(), AgentUpdateParams.builder()
    .version(agent.version())
    .system("You are a helpful coding agent. Always write tests.")
    .build());
System.out.println("New version: " + updatedAgent.version());
```

Two versions appear in that code. `agent.version()` is the one you pass in, taken from the agent object you already held. `updatedAgent.version()` is the one to log, since an update that changes an agent creates a new version.